**Whether to retry a failed federated request in Claude Tag**

Retrying makes sense for some failures in Claude Tag's federated agent access and not for others. When a request can't be sent with a federated credential and the status is 503, the problem is temporary. A deliberate refusal is another matter, since no number of repeat attempts will get it through. You can recognize a deliberate refusal by HTTP 403 together with a reason whose first words are "request blocked".